"Inspect all connections" comes with two trade-offs for a Claude Enterprise MCP tunnel behind a TLS-intercepting forward proxy. First, the forward proxy needs WebSocket settings. Second, once the tunnel client's image trusts the proxy's certificate authority (CA), the proxy can send its own requests to your MCP servers, so require OAuth on each server. Use this choice only for a forward proxy that you trust with both the setup token and the connect token.